**Idle timer fires before Claude's first word. Should it only reset on text?**

*I wrote a client that aborts the stream when no new text has come in for a set time. Hard prompts with thinking trip it.*

Resetting only on text is the cause. During thinking, the Claude API holds the stream open by sending events without any text, such as `thinking_delta` events whose `thinking` string is empty. Your client receives them but doesn't count them as activity.

You have two fixes, and they apply equally to a proxy that times out while waiting for text. Reset the timer on every event, empty or not, or raise the timeout. Expect this wait on Claude Opus 5.6 and Claude Sonnet 5.6 even with `display: "summarized"`, because their summaries arrive only after a block's reasoning ends.